**Q: Is a Claude Code artifact just a static export of my session transcript?**

No, it is neither static nor a plain transcript. A Claude Code artifact is a live, interactive web page that Claude Code builds from the full context of your session. Because it is live, the page updates as the session continues working, so it reflects the work as it moves on instead of freezing at the moment you created it. Anthropic introduced Claude Code artifacts in beta on June 18, 2026, describing them as a way to capture a session as a web page.